**Rampify: search visibility work inside Claude**

Rampify is a plugin listed in the Claude marketplace. Its subject is search engine optimization (SEO) and visibility in AI search. The listing names four offerings: site audits, keyword research, Search Console insights and fix-ready specs for a codebase. Rampify describes the plugin as bringing a content marketing workflow into Claude for both Google search and AI search, and it singles out sites built in code rather than managed by a content management system (CMS).

The listing describes a cycle of three activities that follow a single setup step. A user connects their site once. From then on, Rampify says, Claude can see how the site shows up in Google and in AI answers, plan what to write or fix, and measure what changed.

AI answers are examined through what Rampify calls Discovery research. Six playbooks shape the questions that a buyer would ask:

- category visibility
- comparisons
- scenarios
- developer workflow
- narrative
- market opportunity

The questions are written fresh in the user's conversation. Claude answers them, and Rampify records two things about the answers: whether the user's business comes up, and which sites get cited.

What Rampify captures can also be rewritten for other people in the business. According to the listing, Claude can turn it into an exec memo, a slide outline or a Slack update, written in the company's tone.